**Opus 5.5 is $4 in and $20 out per million tokens, right?**

Yes. Claude Opus 5.5 is priced on the Claude Platform at $4 / MTok (per million tokens) for input and $20 / MTok for output. If you use prompt caching, writing to the cache costs $5 / MTok and reading from it costs $0.20 / MTok, both for a 5-minute TTL (time to live).

As for what it is for, Anthropic describes Opus 5.5 as the "Daily driver for agentic coding and enterprise work." The listed uses are long-horizon coding, large migrations, and multi-step agents that work across enterprise tools and data.